A vending-machine operator's Go service is successfully claiming jobs for its restocking-planner agent, yet nothing executes, because the developer has not worked out what to do with a claimed job.

In a Claude Managed Agents self-hosted sandbox, where tools run on your own infrastructure, claiming and executing are separate steps in the webhook-driven pattern. The poller from `environments.NewWorkPoller` claims work items from Anthropic's queue. For each item obtained through `poller.Next()`, call the Go SDK worker's `HandleItem`, which services that one item without polling:

```go
worker.HandleItem(ctx, environments.HandleItemOptions{
	WorkID:         item.ID,
	EnvironmentID:  item.EnvironmentID,
	SessionID:      item.Data.ID,
	EnvironmentKey: environmentKey,
	WorkSecret:     item.Secret,
})
```

The work ID comes from `item.ID`, while the session ID sits one level down at `item.Data.ID`. Include `WorkSecret` every time, or sessions with memory stores fail at claim time. The whole loop belongs in a goroutine off `context.Background()`.